An `access_token` that begins with `sk-ant-oat01-`, returned beside an `expires_in` count of seconds, shows that a Workload Identity Federation exchange on Claude Platform has succeeded. A Google Cloud workload sends its Claude API calls with that short-lived credential. To get it, the workload first asks the instance metadata server for the Google-signed identity token of its attached service account. It then trades that identity token at `POST /v1/oauth/token`.